**Do I have to recreate a session that stalled on a memory mount error?**

*My Claude Managed Agents session on a self-hosted sandbox went `idle` with `requires_action` shortly after my worker claimed it. There was no error event, but the worker log showed that the memory store wouldn't mount. I assume that session is dead and I need a new one?*

No, the existing session can be recovered. Your worker failed the work item because of the mount error, and the remedy has two steps in a fixed order. First repair the host, for example by making `/mnt/memory` writable for the worker user or removing a leftover directory. Then send a `user.interrupt` event to the session. That re-queues the work, and the next claim by a worker retries the mount.